A wrong expected value, a tool missing from the agent's tool list, or a sum reported where a mean was intended can all sit inside an eval that runs without complaint. Tuning a Claude-powered app against such a measurement does more harm than skipping the tuning, because the apparent gain is an artifact that gets announced as success while nothing real is delivered. `/claude-api hillclimb` guards against this with a required step before round 1 that proves the runnable eval is also trustworthy.